Tomás owns a climbing gym and has drawn a class-booking screen on paper. He wants his staff to click through it before anyone builds it, but he cannot code, and a photo of the drawing does not show how the screen would behave.

Claude Design turns ideas like his into working interfaces. He can start from the sketch, from a screenshot, or from a plain-language description, and Claude builds an interactive prototype as an artifact. From there he has three options: edit the artifact directly, share it with his team, or hand it to Claude Code, the agentic coding tool, to build.

He can reach Claude Design in more than one place. It works inside any conversation with Claude and in the Artifacts tab, and it is also available as a dedicated space at claude.ai/design.